`claude-opus-4-5` is the undated way of naming Claude Opus 4.5, and it refers to the same model as `claude-opus-4-5-20251101`. When Anthropic notified developers on November 23, 2026 of the model's upcoming retirement on the Claude API, it included both IDs under one date, January 22, 2027. Code that sends either string needs a new model before then. The recommended replacements were `claude-opus-5-6` or, for organizations that can't meet Claude Opus 5.6's data retention requirement, `claude-opus-5-5`.